**Large existing app, responsive bugs scattered over many stylesheets. Can Claude fix the files itself?**

Claude Code is the tool that Anthropic's October 10, 2025 article "Build responsive web layouts" presents for this. The article describes it as a command-line tool that analyzes existing stylesheets across a codebase, identifies viewport-specific issues and implements fixes directly in the files. It is built for refactoring responsive layouts in large codebases. According to the article, it requires npm installation and API access. The installation command given there is:

```
npm install -g @anthropic-ai/claude-code
```

It is then launched in the project with:

```
claude
```